**Raising the same error from several places in anthropic-sdk-python**

When two or more places in Anthropic's Python SDK raise the same error, the fix is a named exception subclass for that failure, not a message-format constant combined with a `make_error()` helper. Each failure gets its own subclass, and tool errors subclass `ToolError`. No subclass is needed for a message with a single use, which may remain inline at the raise. Whole families of errors also receive a subclass, as `WorkloadIdentityError` shows. The repository's contributor guide, CLAUDE.md, states these conventions.